**Rollout checklist: adding a permission policy to an existing custom tool**

A custom tool in Claude Managed Agents (beta) is executed by your own application, so the order of these steps matters. Code is for the Python SDK.

1. **Update the SDK.** Tool runners and environment workers from older versions can run calls that were denied. Move to the latest version before anything else.
2. **Make the application act on outcomes.** Each call records its permission check in `evaluated_permission` as `allow`, `ask`, or `deny`. An application that ignores this value can execute denied calls or calls still waiting for approval.
3. **Handle both answers to `ask`.** After you allow a call with `user.tool_confirmation`, your application runs the tool and sends its result. After you deny it, nothing runs, and the agent receives a rejection result containing your `deny_message`. The session moves on when no blocking call remains unresolved.
4. **Reread the name and description.** The `auto` policy has the server allow, deny, or ask about each call, and for custom tools it relies on those two fields. State what the tool changes.
5. **Add `permission_policy` to the tool definition.**

```python
agent = client.beta.agents.create(
    name="Support Agent",
    model="claude-opus-5-6",
    tools=[
        {
            "type": "custom",
            "name": "add_ticket_note",
            "description": "Add an internal note to one support ticket and return the note ID.",
            "input_schema": {
                "type": "object",
                "properties": {
                    "ticket_id": {"type": "string", "description": "The ticket ID"},
                    "note": {"type": "string", "description": "The text of the note"},
                },
                "required": ["ticket_id", "note"],
            },
            "permission_policy": {"type": "auto"},
        },
    ],
)
```